**What `structuredContent` changes for Claude in TypeScript**

`structuredContent`, the optional JSON object on a custom tool result in the Claude Agent SDK, changes what Claude receives from a TypeScript `tool()` handler. When the handler succeeds and the object is non-empty, Claude gets that JSON in place of the result's text blocks. Image blocks and resource blocks from the `content` array still arrive alongside the JSON. The rule has two conditions: the call succeeded, and the object is not empty.